Prioritized fix tasks for a coding agent are what HawkScan security findings can be turned into inside Claude Code. The input is the set of findings from HawkScan's dynamic application security testing (DAST), and the output is fix work ranked by priority for the user's agent. This conversion is performed by the StackHawk HawkScan plugin, as described in its listing in the Claude marketplace.